The prerequisites for Workload Identity Federation (WIF) between Google Cloud and the Claude API span both providers:

- A Google Cloud project whose workload runs on Cloud Run, Cloud Functions, App Engine, Compute Engine or Google Kubernetes Engine (GKE).
- A user-managed Google service account attached to that workload. The Compute Engine default service account does not satisfy this requirement.
- Permission in the Claude Console to create service accounts, federation issuers and federation rules for your Anthropic organization.